After a merger, one developer at a pottery-class marketplace looks after a Ruby scheduling app and a PHP forum. She wants Claude to write class descriptions in the first and summarize threads in the second, all through the company's Google Cloud project.

Claude Models on Google Cloud (Google managed) is supported in both languages, and each install pairs the Anthropic SDK with a Google authentication package. Ruby adds two gems and then uses `Anthropic::VertexClient`:

```bash
bundle add anthropic
bundle add googleauth
```

PHP pulls in both packages with one Composer command and then uses `Anthropic\Vertex\Client`:

```bash
composer require anthropic-ai/sdk google/auth
```

The Google package is spelled `googleauth` in Ruby and `google/auth` in PHP. Both clients rely on Application Default Credentials, which she might have to set up by running `gcloud auth application-default login`.